Picsart Media Studio, a plugin for making videos and images in Claude, can start a project from a built-in template. Under the heading "Start from a Template," its marketplace listing gives this example prompt: "Use the end-card template to make a spring sale outro with a 'Shop now' button." The template named in that request is the end-card template.